Of the three Files API operations around a Claude Managed Agents (beta) session (upload, list and download), just the session-scoped list has a reason to use a beta SDK namespace. Filtering by `scope_id` requires the `managed-agents-2026-04-01` header, and passing it explicitly through `betas` is the sole purpose of routing that call through `client.beta.files`. Upload and download work there as well as on the non-beta `client.files`.